A supervising attorney reads an associate's risk note that says only "data breach, medium." She cannot tell what would have to fail or why that rating was chosen.

The `feature-risk-assessment` skill in the Product Counsel plugin (`product-legal`) from Anthropic's `claude-for-legal` repository rules out entries like this. Each scenario must be specific about what would have to happen for things to go wrong. In place of "data breach," the skill's example reads "the recommendation algo surfaces a user's sensitive category interest to someone who shouldn't see it because X."

Likelihood and severity are each rated Low / Medium / High with a stated reason, "Not just a vibes rating." A likelihood entry might read "Low — would require both X and Y to fail simultaneously." For severity, the skill contrasts "High — regulatory fine + class action exposure + press" with "Low — one angry tweet, no actual harm."